**`sandbox.idleTimeout` and `CMA_SANDBOX_MAX_IDLE` in a key replacement**

These two settings determine how long to wait before you replace the server API key of self-hosted Claude Managed Agents. Stop your clients and your own workers, and then wait 1 minute longer than the setting so that sandboxes save their memory store files.

| Platform | Setting | Default wait |
| --- | --- | --- |
| Kubernetes | `sandbox.idleTimeout` | 6 minutes (31 on 0.15.0 or earlier) |
| Docker Compose | `CMA_SANDBOX_MAX_IDLE` in the running release's `.env` | 2 minutes |